**Tidying the panel for a live demo**

Before a meetup talk, Fenna wants to adjust two details in her Claude chat panel in VS Code. She would like her own words to rotate while Claude works, and she no longer needs the getting-started checklist with the graduation cap icon.

The Claude Code VS Code extension covers both. `claudeCode.spinnerVerbs` sets the verbs that the conversation spinner rotates through while a turn runs. It uses the same `mode` and `verbs` fields as the Claude Code CLI's `spinnerVerbs` setting, and its default value is:

```json
{"mode": "append", "verbs": []}
```

Fenna puts her words in the `verbs` list. For the checklist, she turns on `claudeCode.hideOnboarding`, which defaults to `false` and hides the onboarding checklist. She reaches each setting by searching VS Code's settings for its full name.